**HuggingFaceEmbedding alongside Claude in LlamaIndex**

`HuggingFaceEmbedding`, from `llama_index.embeddings.huggingface`, is the Python class that supplies the embedding model in the Claude Cookbook's SubQuestionQueryEngine recipe (March 1, 2024). The recipe builds it with `model_name="BAAI/bge-base-en-v1.5"` and pairs it with Claude Opus 5.5, which serves as the LLM. The embedding model and the LLM are two separate objects in that LlamaIndex setup.

```python
from llama_index.embeddings.huggingface import HuggingFaceEmbedding
embed_model = HuggingFaceEmbedding(model_name="BAAI/bge-base-en-v1.5")
```